**Turning a one-question agent into a conversation**

Does a Claude API agent that reasons between tool calls need extra code to remember its reasoning for a second question? It doesn't, provided that the loop stored each response whole, thinking blocks included. The earlier reasoning is then sitting in the history. In this Python sketch, `ask` is a helper that adds a user message and runs the tool loop:

```python
ask("Will product MUG-7 sell out before a reorder lands?")
ask("How about MUG-9? Can both share one order?")
```

Both calls write to one list, `messages`, and sharing that list is the whole mechanism.